**Who or what checks a security control**

Some of an organization's security controls can be judged from a value read from the organization, typically a setting, while others can be verified only by a human being. The Claude Compliance API security posture endpoint, `GET /v1/compliance/organizations/{organization_id}/security_posture`, calls the first kind automatic controls and the second kind manual controls. Within the automatic group, a subset has its value compared with a recommended value. The descriptions of a control's `status` values rely on these two terms.